**Where an unfinished block goes**

If a response from the Claude API's beta Messages endpoint stops while a content block is still in progress, that block can be omitted from `content` and reported separately in `incomplete_content`. Its items must never be included in a later request. An empty array means that nothing was omitted or that the omitted block is not shown. Streaming works differently: `message_start` carries an empty array, so the client assembles the list by watching for the block that closes with `incomplete: true`.